**When I declare an API key header for my remote server in the MCP Registry, do I flag it as required or as secret? I assumed I had to pick one.**

You don't have to pick. `isRequired` and `isSecret` are separate fields of a header object, and the MCP Registry documentation's example of an `X-API-Key` authentication header sets both of them to `true`:

```json
{
  "name": "X-API-Key",
  "description": "API key for authentication",
  "isRequired": true,
  "isSecret": true
}
```

That object goes in the `headers` array of a `remotes` entry in `server.json`. The `remotes` property lists remote endpoints, and `headers` instructs MCP clients to send the HTTP headers named there. The MCP Registry is currently in preview, so breaking changes may occur before general availability.